Each product squad at a bicycle maker owns one shared package of Claude instructions, credentials and domain entries for Slack. A developer wants to send every squad only the changes that touch its own package, and is currently guessing from credential names.

The packages are Claude Tag Bundles, and the Activity Feed supplies a direct key. Claude Tag events whose names begin with `ccr_agent_proxy_`, covering Bundles, credentials and rules, hold the Bundle's `id` in `profile_id`. The name follows the feed's vocabulary, in which a Bundle is a proxy profile.

The router keeps a map from Bundle `id` to squad and looks up `profile_id` on each event. Some replaced secrets are an exception and do not hold the Bundle's `id` there, so the router needs a fallback queue for events it cannot place. The Claude Tag API is a beta limited to Claude Enterprise organizations.